**Directory arguments in the MCP Filesystem Server's `args` array**

In Claude Desktop's `claude_desktop_config.json`, the entries that follow the package name in the `args` array are the directories that the Model Context Protocol (MCP) Filesystem Server is allowed to access:

```json
"args": [
  "-y",
  "@modelcontextprotocol/server-filesystem@2.4.1",
  "/Users/username/Desktop",
  "/Users/username/Downloads"
]
```

These paths can be modified, and more can be added. Grant access only to directories that Claude may safely read and modify. The server runs with the user's account permissions, so it can perform any file operation the user can perform manually.